**If Claude kicks off a watch build in the background during `claude -p`, I assume it gets killed at the 10-minute mark like everything else?**

No, provided the main conversation started it. For a background command launched from the main conversation, such as a watch build or a dev server, a non-interactive Claude Code run (`claude -p`) waits until the command either exits or hits its own time limit. The 10-minute cap on background work does not end that wait while the command is running.

Once the command is done, Claude takes one more turn using the outcome. The wait can still end early in some cases, for example if the run reaches a `--max-budget-usd` cap you set.